A game-modding tool has Claude write new quest scripts and add header comments to old ones. A tester loses a finished script when Claude writes a new file under the same name.

Two commands of the Claude API's text editor tool (`text_editor_20250728`) are involved, and the application executes both. `create` takes `path` and `file_text`, and it creates the file or overwrites it. The handler makes a backup if the file already exists, which is the step this tool skipped.

`insert` takes `path`, `insert_line` and `insert_text`, and places the text after line `insert_line`. A value of 0 means the beginning of the file, so a header comment arrives like this:

```json
{"command": "insert", "path": "quests/intro.lua", "insert_line": 0, "insert_text": "-- Intro quest\n"}
```